# Code review: a Text Completions API prompt with a system prompt and reasoning tags

The rules applied here reflect the Claude API as described in the evaluation answers of the Claude Cookbook guide "Retrieval augmented generation" (July 2, 2024). The prompts are shown as Python string literals.

**Submitted prompt**

```python
prompt = "Summarize this support ticket. You are a support analyst."
```

**Comment 1: the turns are missing.** A Text Completions API prompt needs the "\n\nHuman:" and "\n\nAssistant:" turns, which mark the start of the human input and of the assistant response. A prompt sent without them results in an API error.

**Comment 2: the system prompt is in the wrong place.** The sentence that sets Claude's role is a system prompt. With the Text Completions API it belongs in the prompt text, ahead of the first "\n\nHuman:" turn.

**Comment 3: ask for reasoning in tags.** Chain-of-thought prompting has Claude explain its thinking step by step, and XML tags such as `<thinking>` and `<answer>` combine with it. One instruction that does this reads: "Before answering, explain your reasoning step-by-step in <thinking> tags".

**Revised prompt**

```python
prompt = (
    "You are a support analyst."
    "\n\nHuman: Summarize this support ticket. "
    "Before answering, explain your reasoning step-by-step in <thinking> tags."
    "\n\nAssistant:"
)
```

**Comment 4: the Messages API differs.** If this code moves to the Messages API, the role sentence leaves the prompt text. That API accepts the system prompt through the `system` parameter of the request, so "You are a support analyst." becomes the value of `system`.